**Connecting the Statsig connector to Claude**

The Statsig connector for Claude is set up by signing in to Statsig at connection time. During that step the user selects two things: the project, and the access level to authorize. From then on the connector uses that authorized Statsig project access. The set of tools available is not the same in every case, since it depends on the user's access and on how the project is configured.